**Q: New to Claude for Government here. I want to hook up a local MCP server I built to Claude Desktop. Is that allowed?**

Only if your administrator allows it. Claude for Government has a switch on the Config page called **Let members add their own connectors**, and it starts out off. When it is turned on, end users can add local MCP servers of their own in Claude Desktop by opening **Settings** and then **Developer**. Ask your administrator whether it has been enabled. Be aware of where such a server runs: a local MCP server executes as a program under your own user account, and it is covered by neither the sandbox virtual machine nor the Code session sandbox.